**Messages API: the advisor route on Anthropic-managed Google Cloud**

The Messages API is the way to use the advisor tool on Claude Models on Google Cloud (Anthropic managed), and the tool's status there is beta. A request adds a tool of type `advisor_20260301` to `tools` and includes the beta header `advisor-tool-2026-03-01`, which lets an executor model consult a higher-intelligence advisor model. Managed Agents is not listed for the advisor on this platform, although it is listed in beta on the Claude API and on Claude Platform on AWS.